**Continuing cloud work at the desk**

Before lunch, Felipe started a Claude Code cloud session to chase a bug in a web storefront. Back at his workstation, he would rather continue in his terminal, and he was about to copy the exchange over message by message.

The `/teleport` command removes that chore by pulling a cloud session into the current terminal. He types it at the start of a message in Claude Code:

```
/teleport
```

A picker opens, he chooses the storefront session, and Claude Code loads the conversation so he can carry on from there. The shorter `/tp` does the same thing. The command requires a claude.ai subscription, which Felipe has through his own account.